# Support reply: continuing a Claude Sonnet 5.5 chat under a partner's account

Thank you for describing the handoff. Your agency begins conversations on Claude Sonnet 5.5, and your client continues them from their own account by replaying the full transcript, `thinking` blocks included.

Those requests succeed, but the earlier reasoning may not be reaching the model. A Claude Sonnet 5.5 thinking block stays with the account that produced it or with an account linked to that one. When any other account sends it, the block is removed before the model sees it. Blocks from earlier models are not restricted in this way.

Your client can confirm this on the Claude API or Google Cloud Vertex AI by sending the preserved-thinking beta header. Without it the removal is silent. With it, the `reason` separates two causes:

```
{"type": "thinking_dropped", "reason": "organization_binding_mismatch", "path": ...}
{"type": "thinking_dropped", "reason": "model_binding_mismatch", "path": ...}
```

The first entry points to routing between accounts. Setting `prefix_mismatch_behavior`, which controls the response to an edited history, has no effect on it.

The second entry means that the model handling the request cannot read the block. It too is reported only when the beta header is on, and it arrives without the diagnosis header, which belongs to the prefix check for edits. To rule it out, ask which model your client uses. Besides Claude Sonnet 5.5 itself, only Claude Opus 5.5, Claude Fable 5.2, Claude Mythos 5.2, Claude Opus 5.6 and Claude Sonnet 5.6 read its blocks, so a server-side fallback to Claude Sonnet 5 loses them for that request. In the other direction, Claude Sonnet 5.5 reads thinking from Claude Sonnet 5, Claude Opus 4.8, Claude Haiku 4.5, earlier models and Claude Haiku 5.5.